**`"registryType": "npm"`**

`"registryType": "npm"` marks an entry in the `packages` array of `server.json` as an npm package. `server.json` is the file that describes a Model Context Protocol (MCP) server to the MCP Registry, which is in preview. For this type, the only source currently supported is the npm public registry at `https://registry.npmjs.org`.

```json
{
  "registryType": "npm",
  "identifier": "@username/email-integration-mcp",
  "version": "1.0.0",
  "transport": { "type": "stdio" }
}
```